**`CLAUDE_CODE_MAX_RETRIES` and `529` errors**

`CLAUDE_CODE_MAX_RETRIES` is the environment variable that sets how many times Claude Code retries failed API requests (default: 10), but Claude Code doesn't always use the whole count. On `529` overloaded errors, retrying can stop earlier. As one example, a session using an API key on an Opus model stops at the third `529` and shows "Repeated 529 Overloaded errors". If you have set a fallback model, Claude Code switches to that model and doesn't show the error.